**When an MCP App widget should skip its `localStorage` key cache**

Skip the `localStorage` cache of a supersession election key whenever the widget lacks a stable per-instance identifier to store it under. On Claude iOS, that happens as a stored conversation is rehydrated. Caching the key, which determines which copy of an MCP App widget stays active, is only an optimization and was never a correctness guarantee. The condition to check before reading or writing the cache is whether `hostContext.toolInfo.id` is `undefined`.